**Q: Our MCP tunnels list in the Claude Console went from four entries to three after a cleanup. Was the old tunnel deleted outright?**

Probably not deleted. Look at the filter on the **MCP tunnels** page first. An MCP tunnel routes traffic to MCP servers running in your private network, and one that has been archived stays viewable in the Console. Filter the list by **Archived** or **All** and it shows up. Tunnels are workspace-scoped, so also confirm that the sidebar's workspace picker is on the workspace that held it.

Seeing the entry doesn't make it usable. Archiving is permanent, and the tunnel quit accepting connections when it was archived. MCP tunnels on Claude Platform are in research preview.